Three reports, three totals: the ad platform claims one count of conversions, the web analytics dashboard shows another, and the sales database holds a third. A finance analyst at a software company has to explain the gap to her director on Monday.

In the Meta Ads Skills - Automations.app plugin, available in the Claude marketplace, the `meta-ads-attribution-reconciliation` skill addresses this mismatch. It reconciles Meta-attributed conversions, meaning the ones Meta credits to its ads, with analytics and CRM (customer relationship management) data. It does so using three explicit inputs: windows, conversion definitions, and time zones. Stating each one openly lets the analyst compare the systems on the same terms: which period counts, what each system treats as a conversion, and which clock marks the day. The plugin is made by Automations.app.